**Voice calls in Claude Code by plan**

Voice calls are a Claude Code feature offered in Desktop, on claude.ai/code, and in mobile cloud sessions. Among Claude subscription plans, they are available on Pro, Max, Ultra, and Team. Enterprise is the one plan without them. The plan that counts is the one on the claude.ai account used to sign in to Claude Code.